The effort parameter, which steers how much a Claude model thinks under adaptive thinking, has a per-model default on the Claude API. Claude Mythos 5 and Claude Fable 5.2 default to `high`. Claude Opus 5.6, Claude Sonnet 5.6 and Claude Haiku 5.5 default to `medium`. If Anthropic's model comparison shows no default effort value for a model, that model does not support the parameter.